The Console deployment form for Claude Managed Agents (beta) doesn't offer memory stores when the deployment targets a self-hosted environment. This is a limit of the form and not of scheduled deployments, which can attach `memory_store` resources on self-hosted environments as long as an SDK worker is used. The attachment has to be made through the API or the SDK instead.